One client of a market-research summarizer sends a two-line request: zero data retention (ZDR), plus Enterprise Frontier Safeguards. The vendor builds on the Claude API, and Anthropic has told it that its customers ("end customers") apply directly for ZDR. The developer hopes a single process covers both requests.

Claude Platform treats them as two. For ZDR, the vendor follows the end-customer application path: it creates a user profile, sends an enrollment link and waits for Anthropic's review. For Enterprise Frontier Safeguards, it follows the separate onboarding process for a customer who applies to Anthropic.

Before starting, the developer should confirm that two other cases don't apply, because each takes a different route. One is a vendor that uses a cloud platform. The other is a vendor whose end users can't direct or prompt the model.